Sending audio or a file to Claude in a user turn through Anthropic's OpenAI SDK compatibility layer fails with a 400 error, triggered by content parts typed `input_audio` or `file`. Images do work: the layer supports the `url` of an `image_url` part, though it disregards `detail`. Plain strings and `text` parts also work in full, and any `name` on a `user` message has no effect.